The Logo Generator plugin for Claude comes with two components. The first, Logo Generator Megascenes, connects to megascenes.com. The second is named `brand-mark-drawing-megascenes` and is meant for use when a person wants a finished vector brand mark. Both appear under "What's included" on the plugin's page in the Claude marketplace.